A supply-chain consultant wants to see how much a manufacturer sells in each region, but the income statement shows her only one total.

The `edgartools-sec-data` skill in anthropics/cwc-workshops explains why: segment and geographic revenue lives in the financial-statement notes (ASC 280), not in the primary statements. The segment note is where concentration and regional shifts show up. To reach it with the `edgartools` Python package, the skill searches the filing's plain text for likely headings:

```python
from edgar import Company

filing = Company("NVDA").get_filings(form="10-K").latest()
text = filing.text()
for marker in ["Segment Information", "revenue by geographic", "Disaggregation of Revenue"]:
    idx = text.find(marker)
    if idx != -1:
        print(text[idx : idx + 3000])
        break
```

The loop stops at the first marker it finds and prints 3,000 characters from that point, because the note's tables follow the heading.